`"summarized"` is the `display` value that a Claude API request adds to adaptive thinking in order to receive summaries of the model's thinking. It must be requested explicitly. Fable 5/5.1/5.2, Mythos 5/5.1/5.2, Opus 4.7+ and Sonnet 5+ default to an omitted display, under which the thinking text is empty. Timing matters in a stream as well: Claude Opus 5.6 and Claude Sonnet 5.6 deliver a summary only when the thinking block it belongs to finishes.

```typescript
thinking: { type: "adaptive", display: "summarized" },
```